Anthropic's Outside Business Activity Request Form asks an employee for three things: their department, their manager, and a description of the proposed activity. Claude then analyzes the submission against the conflict-of-interest (COI) policy framework. The resulting recommendation is sent to lawyers via Slack for approval, so the approval step stays with Anthropic's legal team.